**Q: If I run the Claude for Manufacturing morning report twice for the same day, the second run replaces the first. Correct?**

A: Correct. The run is written to be idempotent: a re-run for the same production day rewrites that day's report rather than appending a second one. The plugin's scheduling document expects re-runs to happen, either after a late export lands or because someone mistrusted the first run. It regards two reports for one day as worse than one, since the meeting then argues about which is right. Idempotence is one of three properties that the document requires of a run that is safe to execute unattended.